Newly promoted to accounting manager, Dana has a stack of entries waiting for her signature and no list of what to look at first. She wants to start with the basics that would make an entry plainly wrong.

The review checklist in the journal-entry-prep skill of Anthropic's finance plugin names what a reviewer should verify before approving a journal entry. Its first four items cover those basics. Debits must equal credits, meaning the entry is balanced. The accounting period must be correct, and the entry must not post to a closed period. The account codes must exist and be appropriate for the transaction. The amounts must be mathematically accurate and supported by calculations. The skill assists with these workflows but says it does not provide financial advice, and that qualified financial professionals should review entries before posting.